The Statement of Compliance guidance in Anthropic's clinical-trial-protocol skill (anthropics/healthcare) sets out two obligations for each institution engaged in a trial. The institution must have a current Federal-Wide Assurance (FWA) issued by the Office for Human Research Protections (OHRP). It must also provide the protocol, the associated informed consent documents and the recruitment materials for review and approval by an appropriate Institutional Review Board (IRB) or Ethics Committee (EC) that is registered with OHRP.